# Briefing: path and method conventions in the beta Bedrock API

Endpoints in the beta Bedrock API follow a few recurring patterns, with some details that are easy to get wrong.

**Collections take `POST` to create and `GET` to list.** `POST /anthropic/v1/agents` creates an agent and `GET /anthropic/v1/agents` lists agents. Memories work the same way on `/anthropic/v1/memory_stores/{memory_store_id}/memories`, where `POST` creates a memory in that memory store and `GET` lists the store's memories.

**Updates are a `POST` to the item's own path.** An agent is fetched with `GET /anthropic/v1/agents/{agent_id}` and updated by sending `POST` to that identical path. For a memory, the item path is `/anthropic/v1/memory_stores/{memory_store_id}/memories/{memory_id}`: `GET` retrieves it, `POST` updates it and `DELETE` deletes it. The meaning of `POST` thus depends on whether the path ends in an identifier.

**Nested objects carry their parent's identifier.** A memory's path includes `memory_store_id`, and a session thread's path includes `session_id`.

**The two stream paths are shaped differently.** A session's events and a thread's events are both listed on a path that ends in `/events`. Streaming differs: the session adds `/stream` after `/events`, while the thread puts `/stream` straight after `{thread_id}`.

```
GET /anthropic/v1/sessions/{session_id}/events
GET /anthropic/v1/sessions/{session_id}/events/stream
GET /anthropic/v1/sessions/{session_id}/threads/{thread_id}/events
GET /anthropic/v1/sessions/{session_id}/threads/{thread_id}/stream
```